**The `budget` parameter of Create Deployment**

`budget` is an optional parameter of `POST /v1/deployments` in the Claude API's beta Managed Agents. It has `type: "limit"` and a `max_list_cost`, and it is an enforced spend ceiling copied onto each session at session-creation time. Omitting it leaves sessions uncapped. The request is rejected when the deployment agent's model has no public list price. A multiagent roster is re-validated in full each time the deployment fires and copies the cap, and that check fails closed the same way. The amount is in cents, so this example sets $25.00:

```json
"budget": {
  "type": "limit",
  "max_list_cost": {"amount": "2500", "currency": "USD"}
}
```